Audio tours for a city museum start as scripts that Claude writes into a narration tool. The staging environment uses the Google managed version of Claude Models on Google Cloud, while production uses the Anthropic managed one. Curators stare at a spinner during long scripts, and the developer wonders whether an improvement tested in staging will exist in production.

It will. Fine-grained tool streaming is available with the Messages API, for all models, on both Claude Models on Google Cloud (Anthropic managed) and Claude Models on Google Cloud (Google managed). The feature hands over a tool's input as it is generated; by contrast, standard streaming buffers and validates each parameter value before sending it.

To switch it on, the developer adds `"eager_input_streaming": true` to the user-defined narration tool and makes a streaming request. Nothing validates the fragments, so the accumulated input might be invalid JSON and the parse needs error handling.